**Q: Our manual-lookup bot on the Claude API has a "show sources" checkbox that turns citations on. How does that play with prompt caching?**

A: Two things matter here. The first is what to cache. Citations are sub-content blocks and can't be cached directly, but the top-level document content blocks that citations draw on can be. Cache the manuals as document blocks and citations work together with prompt caching.

The second is the checkbox. Enabling or disabling citations modifies the system prompt. Claude's cache is layered `tools` → `system` → `messages`, so flipping the setting invalidates the system cache and the messages cache, which is where your documents live. The tools cache stays valid. Keep citations consistently on or off across requests that should share the cached manuals.